"where did the team's time actually go last month?" is one example of what an accounting practice can ask Claude in place of clicking through its client portfolio. Two others on the same marketplace listing are "what's the VAT position for my practice this quarter?" and "which clients have high-severity data health issues?" The integration behind them is the Dext connector, which supplies the firm's practice data to Claude so that, according to the listing, replies rest on live Dext data.